A procurement specialist is impatient with a tiny vendor contract. The amount is far below anyone's approval limit, yet the reviewing paralegal says it still has to go up the chain because of a clause assigning intellectual property.

The paralegal is applying what the escalation-flagger skill in Anthropic's commercial-legal plugin (anthropics/claude-for-legal) calls an automatic escalation trigger: an item that escalates regardless of the contract's dollar value. The skill expects these triggers to sit alongside the team's escalation matrix, the table of approval authority in the practice profile. It lists the typical ones as unlimited liability, IP assignment, and anything on the playbook's "never accept" lists. Triggers are the first thing the skill has Claude check when matching an issue to the matrix. If IP assignment is among this team's triggers, the issue goes to the person named for that trigger, however small the deal.